**Q: I believe a wealth projection only turns up in the `/pre-meeting` doc if I ask for one. Is that so, and how should I read it?**

Correct. Wealth projection belongs to the "Further reads" block of the `/pre-meeting` template in Anthropic's Claude for Financial Advisors plugin, and that block is added by revision only if the advisor asked for it. Otherwise it is omitted entirely. The block covers four reads: thematic or factor exposure, concentration and flagged issues, peer or model comparison, and wealth projection. The projection shows the platform's percentile bands, both nominal and real, over the platform's horizon. The template describes it as a hypothetical range simulated from forward assumptions, not a forecast or a plan result.